**JWT generation endpoint for the Zoom UI Toolkit**

The JWT generation endpoint is a required backend piece of any app that uses the Zoom Video SDK UI Toolkit, Zoom's ready-made video conferencing components. It generates session tokens in JWT (JSON Web Token) form. The backend can be written in Node.js, Python or any other language. The endpoint uses the Video SDK Secret, and the Zoom plugin for Claude warns that this secret must never be exposed, which is why token generation happens server-side.